After an interview at an immigration clinic, a student has notes mentioning a removal hearing and a check-in with ICE. He dreads retyping both into the clinic's deadline tracker.

Step 7 of the `/legal-clinic:client-intake` skill, in Anthropic's claude-for-legal legal-clinic plugin, spares him that. Whenever an intake surfaces a deadline, Claude must emit a copy-paste-ready `/legal-clinic:deadlines --add ...` block as part of the output. The skill calls this "a required deliverable, not a suggestion," so that the student doesn't have to re-transcribe deadlines into the deadlines skill.

Deadlines that count include an answer due, a hearing, a statute-of-limitations cutoff, a cure period, a filing or notice window, an ICE check-in, a removal hearing, an eviction court date, and a protective order renewal. The blocks appear under Deadlines to log. When an intake surfaces no deadline, the section is omitted, and Claude is told not to fabricate one.